**Q: Is there a mode switch or a `--platform` style option to tell `ant` to go through Google Cloud? I'd like to do it per command.**

The Google Cloud settings themselves act as the switch. The `ant` CLI (use 1.43.0 or later) targets Claude Models on Google Cloud (Anthropic managed) once the project, the workspace ID or the location is set, by variable or by flag. For a single command, pass `--google-cloud-project` and `--google-cloud-workspace-id`. For a whole shell session, export `ANTHROPIC_GOOGLE_CLOUD_PROJECT` and `ANTHROPIC_GOOGLE_CLOUD_WORKSPACE_ID`. `ANTHROPIC_GOOGLE_CLOUD_LOCATION` also triggers it.

The generic `GOOGLE_CLOUD_PROJECT` variable alone doesn't cause the switch. Anthropic credentials such as `ANTHROPIC_API_KEY` or `--profile` outrank these settings, so clear them first.